**Q: Numbers aside, what did Claude Opus 4.6 feel like in practice to the people building Shortcut?**

Nico Christie of Fundamental Research Labs, who leads the AI spreadsheet tool Shortcut, described Claude Opus 4.6 as "a step change in improvement." In Anthropic's case study, Christie broke the effect down by task difficulty: "Hard tasks that were impossible became doable. Medium tasks became easy. Easy tasks were just completely saturated." Christie then compared the shift with software development, adding, "It was a total change, in the same way it was for coding." These remarks are Christie's assessment of how Opus 4.6 performed for Shortcut's spreadsheet work.